**An MRTR round with no modal, and rounds with only one field**

Multi-round tool results (MRTR) on a modern 2026-07-28 MCP connection normally pause at the MCP Inspector's pending-request modal. An embedded `roots/list` request is an exception, since the Inspector replies from your configured roots without asking. The tool that shows this is `mrtr_roots`. To test an `inputRequests`-only round followed by a `requestState`-only round, call `mrtr_edge`. Both belong to the test server defined in `test-servers/configs/mrtr-showcase-http.json` in the Inspector repository.